A pharmacy chain's developer has been stripping patient names by hand from refill messages before testing them with Claude. The production version of the message sorter has to read the real text, which is individually identifiable health information.

The Claude API supports HIPAA-ready integrations for organizations that handle protected health information (PHI). Two things must be in place: a signed Business Associate Agreement (BAA) and a HIPAA-enabled organization. With both, the chain can use supported API features to process PHI while supporting its own HIPAA compliance. The scope has limits. On the Claude API (`api.anthropic.com`), HIPAA readiness applies only to eligible features listed in Anthropic's feature eligibility table, and beta features are generally not covered under the BAA unless explicitly listed as eligible. The developer should check every feature the sorter uses against that table before sending real refill messages.